**Meeting actions, help and status as Zoom Team Chat intents**

Creating a meeting or listing meetings in response to a Zoom Team Chat message depends on first knowing what the user asked for. A large language model can sort the message into an intent, with meeting actions, help and status as the named categories, and the backend then carries out safe actions such as those two meeting operations. This division of work, with the model classifying and the backend executing, comes from the recommended flow in the LLM Integration example of the team-chat skill in the partner-built Zoom plugin (anthropics/knowledge-work-plugins on GitHub).